Server-side compaction in the Claude Messages API manages the context of a long conversation on the API side. It fires when the conversation reaches a threshold that the developer configures. At that point a separate model call summarizes the history, and the agent continues its work from that summary. The Claude Cookbook's agentic search harness, written in Python, sets compaction up through the `context_management` request parameter and sends the beta `compact-2026-01-12` with the request.